**Every "monthly" count in Claude's activity summaries is a 30-day window, right?**

Not every one. In the Claude API's Get Activity Summaries endpoint (`GET /v1/organizations/analytics/summaries`, Claude Enterprise plan, `read:analytics` scope), `chat_cowork_unified_monthly_active_user_count` normally uses a rolling 28-day window. It switches to 30 days when the request filters by `rbac_group_id`, so filtered and unfiltered values cover different spans.

That field is one of three that count users with activity in Chat and Cowork unified. Its companions are `chat_cowork_unified_daily_active_user_count` for the requested day and `chat_cowork_unified_weekly_active_user_count` for a rolling 7-day window. Where Chat and Cowork unified is not available, all three are omitted from the response.